Drafting a response to a Data Subject Access Request (DSAR) within statutory timelines, reviewing a Data Processing Agreement (DPA) from the controller's or the processor's side, and producing a Privacy Impact Assessment (PIA) are three jobs covered by one Claude marketplace plugin. The same plugin also triages processing activities and watches for drift between policy and practice. Its name is Privacy Legal, and its listing is at claude.com/marketplace/plugins/privacy-legal.